**Q: How does `hillclimb` decide what to keep, and when does it quit?**

The `hillclimb` command in the Claude API skill searches a workload's configuration in rounds. Each round proposes a single change and runs the full evaluation set. A change survives only if two things are true: the number moved, and the mechanism the search predicted is visible in the usage data. For example, when Anthropic's search on the tau2-bench retail benchmark kept `low` effort on Claude Opus 5, its status line included `mechanism confirmed (output tokens -34% with calls flat)`. After three consecutive rounds that bring nothing, the search stops and confirms the winning configuration on fresh runs.